Inserting a prompt into a Claude Code conversation through a command of one's own came down to where a Markdown file was kept. When such a file sat in a .claude/commands/ directory, Anthropic's terminal coding tool listed it as a slash command. The feature was called custom slash commands, and it first appeared in release 0.2.31.